Two products in the same category can give their users very different abilities. One support assistant answers only from help content and declines everything else, while another also writes essays on request. Because small design choices like this shift the outcome, a developer building on Claude Platform looks at what end customers can really do instead of matching a product label to Anthropic's examples, which show only typical versions. That check decides whether the offering is promptable or non-promptable, the platform's two classifications for offerings built on Claude.